Friday's demo at a stamp-collecting club's website needs just one thing: proof that the Rust backend can put a question to Claude and print the answer. The volunteer developer has `anthropic` and `tokio` installed and wants to know which pieces a request takes.

With Anthropic's Rust SDK (in beta), two imports and three steps cover it:

```rust
use anthropic::Client;
use anthropic::types::messages::{MessageCreateParams, MessageParam};

#[tokio::main]
async fn main() -> anthropic::Result<()> {
    let client = Client::from_env()?;

    let params = MessageCreateParams::new(
        "claude-opus-5-6",
        [MessageParam::user("What is the capital of France?")],
        16000, // max_tokens
    );
    let message = client.messages().create(&params).await?;
    println!("{}", message.text());
    Ok(())
}
```

`MessageCreateParams::new` takes the model name, an array of messages, and `max_tokens` as its final argument. `client.messages().create(&params).await?` sends the request to `claude-opus-5-6`, and `message.text()` returns the reply's text. Swapping in a question about stamps only changes the string given to `MessageParam::user`.